**Q: I added and verified our KMS key in the Claude Console, so I assume setup is finished for all our workspaces. Right?**

One step remains. On Claude Platform, a customer-managed encryption key (CMEK) gets attached to a workspace after verification:

1. On the Data retention page, pick the workspace in the dropdown menu at the top.
2. Choose the key under **Encryption key** and click **Save**.
3. Tick the checkbox stating that you have read the CMEK documentation, then click **Confirm**.

The Console then shows **Workspace settings updated.** Choose the workspace carefully, because the attachment is permanent. The workspace must retain data, and a new one is the best choice, since data that already exists stays under Anthropic's key.